Looking up your organization's plugin IDs takes the `read:plugins` scope. Seeing which plugins a Bundle holds takes `read:claude_tag`, and modifying that list takes `write:claude_tag`. All three go on an Enterprise Admin API key, which you place in the `ANTHROPIC_API_KEY` variable. Together with a Bundle ID starting with `capp_` and the API's general prerequisites, this is what a Claude Enterprise organization needs to manage the plugins that a Claude Tag Bundle loads in Slack through the beta Claude Tag API.